**Delegating part of a task to a specialist**

When a developer wants Claude to hand off a portion of a task to a specialist, the Claude plugin can ship that specialist with it. The handoff works in Claude Code and Cowork. In chat the specialist is skipped unless the conversation has the unified Claude experience. These specialists are called agents, and plugins that don't need delegation can leave them out.